**Decision guide: finding the right Mollie MCP server tool**

The Mollie MCP server is the toolkit behind Mollie's plugin in the Claude marketplace. It presents the Mollie API to AI agents as individually named tools. The marketplace entry lists those tools alphabetically, so this guide regroups them by the object that each name refers to. To choose a tool, decide first which object the task concerns, then look in the matching row.

| If the task concerns | The tools include |
|---|---|
| A payment | `CreatePayment`, `CreatePaymentForCustomer`, `GetPayment`, `AggregatePayments`, `GetPaymentMethod` |
| A capture | `CreateCapture`, `GetCapture` |
| A payment link | `CreatePaymentLink`, `GetPaymentLink`, `AggregatePaymentLinks` |
| A customer | `CreateCustomer` |
| A mandate | `CreateMandate`, `GetMandate` |
| A subscription | `CreateSubscription`, `CancelSubscription` |
| A balance | `GetBalance`, `GetBalanceReport` |
| A settlement | `GetNextSettlement`, `GetOpenSettlement` |
| An invoice | `GetInvoice`, `CreateSalesInvoice` |

Several names sit close together and are easy to confuse. Payments and payment links have parallel but separate tools: `GetPayment` is distinct from `GetPaymentLink`, and `AggregatePayments` is distinct from `AggregatePaymentLinks`. Payment creation comes in two forms, `CreatePayment` and `CreatePaymentForCustomer`. Settlements also have two tools, one whose name refers to the next settlement and one whose name refers to the open settlement. The invoice pair is not symmetrical, because the creation tool is called `CreateSalesInvoice` while the retrieval tool is simply `GetInvoice`.

The groupings follow the wording of the tool names, since Mollie's marketplace entry does not describe each tool separately.